**Claude Tag for marketing teams: how prompts work**

Claude Tag puts Claude in the Slack channels where a marketing team already works. A prompt is an ordinary Slack message that tags `@Claude`, pasted into the channel that holds the relevant work. That might be an intake channel where other teams post requests, a campaign channel during a launch, or the channel where lead numbers get discussed. Claude reports its progress in the message's thread and posts the finished result in that same thread. Depending on the prompt, the result can be a doc-backed answer, a recap, a draft, a list of CRM records or a scheduled digest.